A lawyer moving from a consumer app company to a business software vendor wonders how a drafting assistant will know that her new employer handles data differently.

The privacy-legal plugin in Anthropic's claude-for-legal GitHub repository covers this in the "Who we are" section of its practice profile, which the cold-start-interview skill writes. The skill's premise is that a B2B SaaS processor has almost nothing in common with a consumer app controller, so it establishes which kind of company this is first.

The section records the company type; whether the company is primarily a controller, a processor or both, and for whose data; the regions where data lives; the privacy team's size; the data protection officer's name or "no formal DPO"; and the escalation contact. It also lists open regulatory matters and the regulatory footprint, with GDPR, CCPA and HIPAA as examples. Only regimes that apply are listed.